Single-page changelogs covering a decade of releases keep flooding the context of a dependency-upgrade bot. Its author has been telling the agent to read only the top of each page, but the whole text arrives regardless.

The `web_fetch` tool in Claude Managed Agents, which retrieves content from a URL, accepts `max_content_tokens` on its `configs` entry in `agent_toolset_20260401`. The value is a positive integer, and it caps how much fetched text content enters context:

```json
{
  "type": "agent_toolset_20260401",
  "configs": [
    {
      "type": "web_fetch",
      "name": "web_fetch",
      "enabled": true,
      "max_content_tokens": 50000
    }
  ]
}
```

The cap covers text only. Binary content such as PDFs is not capped by it, so a library that publishes its release history as a PDF is unaffected by this setting. `max_content_tokens` applies to `web_fetch` and is not a `web_search` setting.